A composed class, meaning one whose fields are instances of other classes, keeps its layers when the Claude Java SDK derives a structured outputs JSON schema from it. Each such field turns into its own object within the response.

```java
static class A {
    public String a;
}

static class B {
    public String b;
}

static class Composed {
    public A composedA;
    public B composedB;
}
```

With `Composed` as the schema class, the JSON output is nested, and the field names are the outer keys:

```json
{
  "composedA": { "a": "hello" },
  "composedB": { "b": "world" }
}
```